Reach for the Claude Tag API, a Claude Enterprise beta that manages Claude as a Slack teammate, when one of these goals applies:

- Turning Claude on only in approved Slack channels.
- Letting a script give a channel its tools.
- Auditing Claude Tag settings.
- Keeping Claude Tag configuration in version control.
- Managing Claude Tag with Terraform.

The last two items are configuration-as-code workflows, in which Claude's Slack setup is described in files.